**Choosing a prompt cache lifetime in Claude Code**

A prompt cache entry lasts for a set time to live, or TTL. Claude Code 2.1.108, released April 14, 2026, added two environment variables that control this lifetime, along with two warnings tied to caching.

| You want | Variable | Notes as of 2.1.108 |
|---|---|---|
| A 1-hour TTL | `ENABLE_PROMPT_CACHING_1H` | Opt-in; covered API key, Bedrock, Vertex and Foundry |
| A 5-minute TTL | `FORCE_PROMPT_CACHING_5M` | Forced the shorter lifetime |
| To keep an older Bedrock setup running | `ENABLE_PROMPT_CACHING_1H_BEDROCK` | Deprecated but still honored |

If you are writing new configuration for Bedrock, pick `ENABLE_PROMPT_CACHING_1H` rather than the deprecated name that ends in `_BEDROCK`. An existing script that set the older name kept working in that release.

**When caching is turned off.** From 2.1.108, Claude Code showed a warning at startup if any of the `DISABLE_PROMPT_CACHING*` environment variables had disabled caching. When you see that warning and did not intend it, look for such a variable in the environment that launched Claude Code.

**When you are about to change models.** The same version taught `/model` to warn before a switch in the middle of a conversation. The reason given was that the next response re-reads the full history uncached. Treat the warning as a decision point: the longer the conversation, the more history that next response reads without the cache.